The webinar "How to transform work with Claude for Excel and Claude for PowerPoint," which Anthropic offers on demand, lets viewers watch how teams at leading financial firms use Claude. Three kinds of analyst-grade work are named as being compressed: modeling, formatting and presentation work. Anthropic says that customers speak directly about delivering analyst-grade outputs with greater speed, precision and quality than before.